Claude Platform's Models API answers queries about a Claude model's limits and capabilities, so a program can obtain them directly. Claude Opus 5, the legacy model with the Claude API ID `claude-opus-5`, is one model whose limits and capabilities can be looked up this way. The Models API is the fitting feature whenever software, rather than a person reading a specification table, needs that information.